The MCP App supersession key, which determines the newest widget copy in a Claude conversation, is minted on the server instead of being taken from client mount time. Mount time doesn't reflect tool-call order. When a user reopens a stored conversation, Claude lazy-mounts widget cells as they scroll into view. An older widget can therefore mount after a newer one, and an election based on client timestamps would rank it as newest.